# True or false: Claude voice mode, dictation, and languages

Voice mode is in beta on the Free, Pro, Max, Team, and Enterprise plans. Each statement below is followed by its answer.

**"Dictation and voice mode are two names for one feature."**
False. Dictation turns speech into text so that you can enter prompts by speaking. In voice mode the conversation runs both ways, with you speaking to Claude and Claude speaking back.

**"I can speak my prompt in Claude Code."**
True, through dictation, which is available in Claude Code and in Claude Cowork. Voice mode is not available in either product.

**"Voice mode can draw on the projects and skills I set up in Cowork."**
False. Since voice mode isn't available in Cowork, it cannot reference those projects or skills.

**"Languages other than English require a paid plan."**
False. Voice mode supports many more languages on all plans, and on Claude Mobile, Claude Desktop, and the web alike. Non-English support is in beta.

**"Changing the app's display language also changes the voice language."**
False. The voice language stays as it was. To set it, open Settings > General, find Voice > Language, and choose a language there.

**"I have to open settings to change languages in the middle of a voice conversation."**
False. Asking Claude to switch languages during the voice conversation is another way to do it.